**Q: One workflow run wrapped up and, instead of answering me, my Claude Managed Agents agent launched a second one. Is it allowed to do that?**

It is. When a workflow run ends, the session's agent normally gets a turn to read what the run did, and from there it can either answer you or start another run. A workflow run is one background execution of a program the agent wrote, and starting one needs no approval step, so a follow-up run can begin in that turn. Plan for a third outcome as well: in some cases the agent's turn comes later, and in some it doesn't come at all. Your client can follow runs on the session's event stream. This feature is in beta.